A single-request batch is how a developer primes the prompt cache in Claude's Message Batches API. Given a set of message requests that share a prefix, the developer submits a batch containing only one request, and that request carries the shared prefix plus a 1-hour cache block. Processing it writes the prefix to the 1-hour cache. This opens the most cost-effective way of using the 1-hour cache with batches, and the other requests follow once it completes.